# Four fields, four declarations: writing a schema type for Claude

A sales email mentions a person, an address, a plan and whether a demo is wanted. With JSON outputs, the structured outputs feature that makes Claude's response follow a schema, those four items are declared once as a type, and each Claude SDK has its own conventions for that declaration.

TypeScript uses a Zod object:

```typescript
const ContactInfoSchema = z.object({
  name: z.string(),
  email: z.string(),
  plan_interest: z.string(),
  demo_requested: z.boolean()
});
```

Sent to `client.messages.parse()` as `output_config: { format: zodOutputFormat(ContactInfoSchema) }` with `claude-opus-5-6`, an email from John Smith about the Enterprise plan yields a `response.parsed_output` such as `{ name: 'John Smith', email: 'john@example.com', plan_interest: 'Enterprise', demo_requested: true }`.

Go, where a struct as the schema is a beta feature, attaches a `json` tag to each field:

```go
type ContactInfo struct {
	Name          string `json:"name"`
	Email         string `json:"email"`
	PlanInterest  string `json:"plan_interest"`
	DemoRequested bool   `json:"demo_requested"`
}
```

Java adds a rule about where the class is declared. A class given to `outputConfig()` should be top-level or, when nested, marked `static`:

```java
static class ContactInfo {
    public String name;
    public String email;
    public String plan_interest;
    public boolean demo_requested;
}
```

PHP asks for an interface and a trait. The SDK reads the PHP 8 property types, derives a JSON schema from them and transforms it:

```php
use Anthropic\Lib\Concerns\StructuredOutputModelTrait;
use Anthropic\Lib\Contracts\StructuredOutputModel;

class ContactInfo implements StructuredOutputModel
{
    use StructuredOutputModelTrait;

    public string $name;
    public string $email;
    public string $plan_interest;
    public bool $demo_requested;
}
```

The class name then goes to `$client->messages->create()` as `outputConfig: ['format' => ContactInfo::class]`.